Homeowners planning a kitchen remodel go back and forth with an estimating assistant about cabinets, tiles and plumbing. By the thirtieth exchange, each request from the backend carries the previous twenty-nine again. The developer wishes that the server could remember, and she hopes to drop her conversations table as well.

Only the first wish is on offer. The Claude Messages API is stateless by default, which is why the full history travels with every request. Message threads, a beta feature, let the API keep the conversation so that each later request contains only the new messages.

Her table has to stay. A thread is best-effort and short-lived: she should plan for it to expire 5 minutes after the last response that the API stored, and the API deletes it no more than 1 hour after its last use. The application therefore continues to store the whole conversation itself.